**Freeze or proceed? Housekeeping edits while a change is under review**

Suppose you uploaded a new logo to a live Sign in with Claude OAuth app (beta), and the Claude Console sent the app back to review. Sending that change for review required the homepage to be on a proven domain, meaning a domain whose control you've shown. The only change excused from that condition is one that does no more than remove the homepage or the logo.

Meanwhile, small jobs on the redirect URIs (the addresses the browser returns to after sign-in) keep arriving. Handle them like this.

- **A developer wants a callback on `localhost`, `127.0.0.1`, or `[::1]`.** On a normal day this needs no proof and starts no review. During the review the local URI still needs no proof of its own, but the homepage must be on a proven domain.
- **Someone wants to delete an obsolete URI or move one up the list.** Removal and reordering never start a review. Their usual lack of any proof requirement is suspended mid-review, when the homepage condition applies to them as well.
- **A new public callback is requested.** Both the homepage and the new URI have to be on proven domains.
- **A colleague worries about an old URI on a domain nobody proved.** Leave it. URIs that are already registered don't need proof during a review. Be careful about deleting it, because a non-local URI added to a live app must be on a proven domain.

Before any of these edits, confirm the homepage's domain. It is the one requirement shared by every redirect URI change made while the review is open.